**Q: Export says "This export is over the import limit of 20 GB or 5,000,000 files." What now?**

Look for a **Shorten date range** button in that dialog. If Claude Desktop on third-party (3P) offers it, click it, select a shorter range, and click **Export**.

A shorter range won't move all your sessions. If you need every session on the new device, ask your administrator to copy your data instead. In a copy, the administrator moves your application-data directory and related folders to the same paths on the new device. It's available on devices configured through MDM or the Enterprise Admin Console, it needs the same platform, OS user name, and home-directory path on both devices, and it replaces data already on the new device.